The Built-in browser setting for Claude Cowork, available to Team and Enterprise organizations, has two effects when it is off: users can't open the built-in browser, and Claude can't use it. Its scope ends there. Claude in Chrome, the extension that lets Claude work in a user's own Chrome browser, isn't affected by this setting, and neither is the browser in Claude Code.